The **Share** control sits at the top of a Claude Code cloud or Remote Control session and is where a link to the session is made. Before using it, the sharer checks the session for sensitive content. Then the steps are to select **Share**, choose **Team** or **Public** depending on which one the plan offers, select **Copy link**, and send the link to the recipients.